For a music creator seeking inspiration for the next project, Splice proposes a stack of complementary sounds as a starting point; that is the claim on its Claude marketplace listing. Building such stacks is the work of one particular tool in the Splice MCP Server, and that tool is called Create.